**Lessons on images, PDFs, citations and prompt caching**

A developer looking for instruction on image support, PDF support or citations in the Claude API will find these topics next to each other on Claude Academy. The same set of lessons includes extended thinking, prompt caching with its rules and a lesson showing it in action, and code execution together with the Files API. This set is the "Features of Claude" module, found in the course "Building with the Claude API".